A travel-itinerary agent on the Claude API has three candidate speedups waiting: prompt caching, running independent read-only tool calls concurrently, and removing commentary between tool calls. The developer's plan is to ship all three to a test branch, time it once and move on. A colleague suggests timing each one and adding up the savings.

Both plans leave a gap. The first can't show which change helped or whether one hurt. The second assumes that effects add, and in Claude API latency work they don't simply add.

The method has two stages. First, each change is measured alone against the current setup. Then the ones that helped are measured together, which gives the combined figure directly. If only caching and concurrent calls help alone, the developer runs that pair as one more configuration. Where many levers compete, or model and effort are in play, a search over configurations is the alternative.